**Matching tool results to calls when an API has no call ids**

MCP (Model Context Protocol) sampling identifies tool calls by id: `ToolUseContent` has an `id` and `ToolResultContent` has a `toolUseId`. One model API lacked that concept and relied on position, expecting results in precisely the order of the tool use parts. SEP-1577 (created 2025-09-30, Final, kept as a historical record) pointed to a workaround: the sampling implementation could create its own tool call ids, then sort the results back into order with them. The API in question was the Gemini API, which used a `function` role comparable to the `tool` role in OpenAI's API.